Routing requests to different Skill sets by task type lets a role draw on a large collection without sending all of it at once. Merging narrow Skills into broader ones is the other approach, and it lowers the count. Both address the same ceiling: a Claude API request supports at most 20 Agent Skills.